An interactive history chatbot has two front ends: a web page that shows text as it is generated, and an email digest that waits for the complete answer. Both parse Claude API responses and append them to a stored conversation. The developer wonders what the parsers will receive once another model has taken over a declined request.

This is a server-side fallback, requested through the `fallbacks` field. What the response holds after a fallback is specified for both streaming and non-streaming requests, which covers the web page and the digest respectively. There are also rules for what the developer sends back on the next turn of the conversation. The Server-side fallback responses reference covers both topics, so the developer updates each parser from it and follows the next-turn rules when building the conversation history.